Marisol runs a small bakery and has a finished website sitting on her laptop. Her nephew built it, and he also left behind an older project on the previous generation of the same AWS hosting tool. She wants help from Claude in getting the new site online, and she wonders whether the same help extends to the older project.

The AWS Amplify plugin fits both needs. It is listed on the Claude marketplace at claude.com/marketplace/plugins/aws-amplify, and its purpose is deploying and hosting websites and web apps on AWS with AWS Amplify Gen 3. The listing adds that it "Also covers existing Amplify Gen 2 projects," so her nephew's earlier work falls within its scope if it was built on Gen 2.

To get the plugin, Marisol opens that marketplace page and selects "Add to Claude," a link that opens in a new tab.